**Q: We run a similar Claude smart report for engineering every month, and I've been retyping my questions each time. Is there a way to keep them, or do only the pre-built templates get reused?**

You can make your own. On Claude Enterprise, smart reports support custom templates, which save your questions and your custom insights so you can reuse them in future reports. Custom insights are the questions Claude answers for every analyzed session and counts in the report.

Once the questions and custom insights are set up the way you want, click "Save as template" under **Report template**. The next time you create a report, you can select that saved template instead of a pre-built one, and you can still customize the questions to fit that report.